How does `claude-opus-5-6` come up with "Alice" when asked "What's my name?" on a second call? The name is in the request itself: the client sends "My name is Alice.", the assistant's earlier reply and the new question together. Without a message thread, resending is the only reason the earlier turn is available. In the Anthropic Python SDK, a small class of your own can keep the list and resend it on each `send`; here it is named `ConversationManager`.

```python
conversation = ConversationManager(
    client=anthropic.Anthropic(),
    model="claude-opus-5-6",
    system="You are a helpful assistant."
)
conversation.send("My name is Alice.")
print(conversation.send("What's my name?"))
```